**How broad is Didit's coverage, and is any of it free?**

Didit's listing in the Claude marketplace claims coverage across 220+ countries, 14,000+ document types and 48+ languages. It also advertises 500 free verifications every month. These figures are the listing's own claims, given in its description of the Didit MCP server, the component that lets Claude verify identities and businesses and screen for fraud over natural language. The same listing says that users can track billing and credit balance through the server.